**`create_sdk_mcp_server` (Python Claude Agent SDK)**

`create_sdk_mcp_server` is imported from `claude_agent_sdk` and wraps functions decorated with `@tool` in an in-process MCP server. Wrapping is the first step in registering custom tools with Claude; the server is then passed to the MCP servers option of `query()`. The call below gives the server a `name`, a `version` and a `tools` list containing `convert_units`, a function already decorated with `@tool`.

```python
from claude_agent_sdk import create_sdk_mcp_server

converter_server = create_sdk_mcp_server(
    name="converter",
    version="1.0.0",
    tools=[convert_units],
)
```